`simulate.py` is the simulation script that the Clinical Trial Forecast skill (anthropics/life-sciences) has an agent write for a trial. The skill's simulation brief limits its dependencies with the phrase "numpy/scipy/stdlib only", meaning numpy, scipy and the Python standard library. The script must also accept two kinds of command-line override:

```
--scenario <id>
--set <param_id>=<value>
```

The first takes a scenario id, and the second takes a parameter id together with a value for it.